`cache_creation.ephemeral_5m_input_tokens`, in the `usage` of a Claude API response, is where writes from the automatic breakpoint on server tool results are reported. The API adds that breakpoint when a request with prompt caching uses a server tool such as web search. Its TTL (time to live) is always the default 5 minutes, whatever TTL your own `cache_control` markers specify, so the field can be nonzero even if all of them use 1 hour.